Prioritized options in Anthropic's support messenger give a faster path during a business-critical outage. They are available to organization owners and admins on qualifying Claude Enterprise plans, so both the role and the plan have to match. Separately from the messenger, Anthropic's status page always shows the current platform status and can be checked during an outage.